**New to the compliance feed: what does `github_app_installation_linked` mean?**

*I pulled our activities and found this type. Did somebody install something?*

That entry in the Claude Compliance API activity feed (`GET /v1/compliance/activities`) means a GitHub App installation was linked to your Claude organization. The app is either the Claude GitHub App or the Claude Approvals GitHub App, and an "installation" is a GitHub organization or user account where that app is installed. So the activity marks the link to your organization. Once the link exists, your organization's Claude Code features can act on that GitHub account's repositories through the installation. The response object is named `GitHubAppInstallationLinked`. To list only these events, pass `github_app_installation_linked` in the `activity_types[]` query parameter.